The page object returned by a `list()` call in the Anthropic Python SDK supports manual pagination. It has three methods for this: `has_next_page()`, `get_next_page()` and `next_page_info()`. Two attributes complete the set: `data` holds the current page's items, and `last_id` is the cursor. With the Claude Message Batches API, they can be used like this:

```python
first_page = client.messages.batches.list(limit=20)
print(first_page.data, first_page.last_id)
if first_page.has_next_page():
    second_page = first_page.get_next_page()
```